**How to plan a houseplant-care app that uses Claude**

**Step 1: Pick the client.** If the app is written on Apple's Foundation Models framework, the Apple Foundation Models Swift package supplies Claude as a language model. A backend using an Anthropic SDK can add SDK middleware, which runs your code before every request leaves and after its response returns. Keep the OpenAI SDK compatibility layer, which calls the Claude API through the OpenAI SDK, for its intended purpose of testing and comparing models.

**Step 2: Accept leaf photos.** With vision, Claude can read and analyze the images you send. Vision is a feature that works across Claude Platform's APIs; consult its page to see where it can be used.

**Step 3: Supply care advice.** Wrap matches from your own plant database in search result content blocks, giving each a source and a title, and Claude can cite them in the manner it cites web search results. Add the web search tool for current information, and the web fetch tool to pull in whole pages or PDF documents from given URLs. Both are server tools. An allowed-domain or blocked-domain list controls which sites they can reach, and dynamic filtering lets code that Claude writes and runs filter the content ahead of the context window.

**Step 4: Remember each plant.** A watering history has to outlast one chat. The Messages API memory tool lets Claude keep and read such information across conversations in a directory of memory files. The SDK's memory tool helpers manage the tool's interface and its tool-use loop, so the storage is the one piece left for you to implement.